To see which products and which models made up a monthly usage invoice, an organization on a sales-assisted Claude Enterprise plan can open Organization settings > Billing and look beside that invoice. Where the breakdown is offered, it can be read there or saved in CSV or PDF form. The label to click, if the invoice has it, is "View detail".